**Responding to a missing or wrong password in a Zoom Video SDK session**

When a session asks for a password, or rejects the one given, a Linux bot can enter a password or leave. The Zoom plugin's session-join example shows both options only as comments and does nothing beyond printing a message. Entering or retrying uses `handler->inputSessionPassword(...)`, and leaving uses `handler->leaveSessionIgnorePassword()`. The `handler` argument is the `IZoomVideoSDKPasswordHandler*` given to the `onSessionNeedPassword` and `onSessionPasswordWrong` callbacks.

```cpp
void BotDelegate::onSessionPasswordWrong(IZoomVideoSDKPasswordHandler* handler) {
    printf("[EVENT] Wrong session password\n");
    // Retry with correct password or leave
    // handler->inputSessionPassword("correct-password");
    // handler->leaveSessionIgnorePassword();
}
```